The `--json` flag on the Claude Code commands `claude plugin enable`, `claude plugin disable`, and `claude plugin update` prints the result as one JSON object on the last line of stdout, in the same format as `claude plugin install --json`.

```bash
claude plugin disable formatter --json
```

The object always has `command`, `outcome` (`ok` or `failed`), and `message`; other fields such as `failureCode` appear only when they apply. A usage error, such as an invalid `--scope`, prints no result line and exits `1` with the reason on stderr.